**Session resources for GitHub in Claude Managed Agents (Java)**

`client.beta().sessions().create(...)` is the Java SDK call that starts a Claude Managed Agents session, and it is also where a GitHub repository gets attached. The repository enters the session as a session resource, an item added to the creation parameters with `.addResource(...)`. The call lives under the SDK's `beta()` namespace. Here `agent` and `environment` are objects created earlier.

```java
var session = client.beta().sessions().create(SessionCreateParams.builder()
    .agent(agent.id())
    .environmentId(environment.id())
    .asyncTools(BetaManagedAgentsSessionAsyncToolsEnabledParams.builder().build())
    .addResource(BetaManagedAgentsGitHubRepositoryResourceParams.builder()
        .url("https://github.com/org/repo")
        .mountPath("/workspace/repo")
        .authorizationToken("ghp_your_github_token")
        .build())
    .build());
```